Each morning, mobile developer Jonas finds the same pile on his open GitHub pull requests: a red test run, a conflict with the main branch, two notes from a colleague, and several comments from a review bot. Clearing it takes him until lunch.

PR Steward is the Claude Ship agent that pushes fixes for this kind of backlog. It works on failing checks, merge conflicts, and review comments, whether they come from human reviewers or from review bots such as Code Review, the Claude Ship agent that finds problems. PR Steward pushes commits containing its fixes, and a fix can start another review.

It is in public beta on Team and Enterprise plans. At first, the repository should be set to **Manual (@claude steward)**. PR Steward is designed not to approve or merge pull requests.